**Q: Suppose Claude modifies one of my claude.ai skills during a Claude Code terminal session. That edit doesn't get saved back to my account by itself, correct?**

Correct. A synced skill is one that you enabled on your claude.ai account and that was carried over to a Claude Code terminal session signed in with the same account. If Claude edits such a skill in the terminal, the change isn't saved to your claude.ai account. Claude Code doesn't leave you to discover this later. It tells you two things: that the change isn't saved to your account, and how to save it. To keep the edit on your account, follow the instructions that Claude Code gives you.